Claude Sonnet 3.6, when it came out in 2024, produced the biggest leap that Cognition had seen in its internal benchmark score, CEO Scott Wu told Anthropic. Cognition, which makes the AI software engineer Devin, started using the model internally, and its merged pull requests (PRs) per week rose 3.5x. Wu attributed the increase to there being many more tasks that people could start to work on with that model.